**Channel watching in Claude Tag**

A channel watch is a Claude Tag routine in which Claude follows Slack channels you name and posts in the current channel when something matches your topic:

```text
@Claude watch #product-announce, #eng-announce, and #design-announce. Once a day, post here if anything is relevant to user education. Skip days with nothing.
```

A watch stays useful when the message names both the channels and the topic. It can also cover the channel you are writing in, as in "keep an eye on this channel and post a morning summary".